The Chat tab and advanced file analysis in a managed Claude Desktop deployment are opt-in features, each with its own switch. They became generally available in v1.21459.0 (2026-07-14), having been Beta before that. A JSON configuration turns both on inside the `chatSurface` object:

```json
{
  "chatSurface": {
    "enabled": true,
    "advancedFileAnalysis": true
  }
}
```

For plist or registry deployment, the tab's MDM key is `chatTabEnabled`, which v1.13576.0 introduced on 2026-06-16. The file analysis key is `chatAdvancedFileAnalysisEnabled`, which v1.14271.0 introduced two days later, on 2026-06-18.